PulseAudio is required on Linux for the raw audio features of the Zoom Video SDK, as stated in the partner-built Zoom plugin's architecture guide. Setup installs the package with apt and writes a config file, `~/.config/zoomus.conf`, holding a `[General]` section with the line `system.audio.type=default`.

```bash
sudo apt install -y pulseaudio
mkdir -p ~/.config
echo "[General]" > ~/.config/zoomus.conf
echo "system.audio.type=default" >> ~/.config/zoomus.conf
```